A sales director at a packaging supplier keeps what her team knows about customers and prospects in Endgame. Much of her week goes to getting ready for meetings, writing to buyers afterward and checking which deals are moving. She wants Claude to help with that work using the same customer information.

The Claude marketplace lists a plugin for this purpose, named Endgame, at claude.com/marketplace/plugins/endgame. According to its listing, the plugin lets users draw on their Endgame customer and prospect context to prepare for meetings, write follow-ups, review pipeline and calls, map stakeholders, summarize customer evidence, and more. It suits her because the context it uses is her own Endgame context. To get it, she opens the listing page and selects "Add to Claude," which opens in a new tab.